Creating a tool-configured agent in Claude Managed Agents over plain HTTP means telling the API four things in headers: the body format, the API key, the API version and the beta in use. A shell script can collect them in a Bash array:

```bash
HEADERS=(
  -H "Content-Type: application/json"
  -H "x-api-key: $ANTHROPIC_API_KEY"
  -H "anthropic-version: 2026-10-21"
  -H "anthropic-beta: managed-agents-2026-04-01"
)
```

The script expands the array as `"${HEADERS[@]}"` in a cURL command, passes the JSON agent definition with `-d`, and sends it as a `POST` to `https://api.anthropic.com/v1/agents`.